A chat interface that renders Claude Messages API events as they arrive will have nothing new to show for a while once a URL has been streamed in a tool call. Content is being retrieved during that time, and events resume with the fetched result, followed by the rest of Claude's response. This silence is expected behavior whenever the web fetch tool runs with streaming enabled.